**`displayName()` and `latestVersionId()` on `BetaSkill` (Anthropic Java SDK)**

`BetaSkill`, the Skill object of the beta Skills service, received these two accessors in Anthropic Java SDK 2.59.0 (2026-08-27). `displayName()` took over from `displayTitle()`, a rename that also applied to `SkillCreateParams`. `latestVersionId()` took over from `latestVersion()`. In the same release, `SkillListPageResponse` and `VersionListPageResponse` dropped `hasMore()`.

```java
// skill is a BetaSkill
skill.displayName();      // was displayTitle()
skill.latestVersionId();  // was latestVersion()
```